**Keeping a competitive matrix current in Claude Cowork**

Competitors keep shipping after a teardown is finished, so the matrix needs refreshing. Claude Cowork can check weekly, say every Monday at 9am, whether a new quarter folder exists under `Product/competitive`. When one does, it runs the Product Management plugin's `/competitive-brief` skill, writes the matrix and gap brief into that folder, and posts a one-line summary of new exposed cells. The feature behind this is the scheduled task, which you request from Claude or find under Scheduled in the sidebar.